Fatima's fintech team has Claude model access in AWS and an IAM role ready for GitHub. She is writing the steps that let Claude handle pull requests through that account, and she wonders whether the region must be repeated in every step.

The Claude Code GitHub Action runs through Amazon Bedrock with two provider-specific steps. First, `aws-actions/configure-aws-credentials@v4` assumes the role whose ARN is stored in the `AWS_ROLE_TO_ASSUME` secret. Fatima replaces `us-west-2` with her own region once, because this step exports it as `AWS_REGION` for the rest of the job. The Claude step then selects Bedrock with `use_bedrock: "true"` and names the model through `claude_args`:

```yaml
- name: Configure AWS Credentials (OIDC)
  uses: aws-actions/configure-aws-credentials@v4
  with:
    role-to-assume: ${{ secrets.AWS_ROLE_TO_ASSUME }}
    aws-region: us-west-2

- uses: anthropics/claude-code-action@v1
  with:
    github_token: ${{ steps.app-token.outputs.token }}
    use_bedrock: "true"
    claude_args: '--model us.anthropic.claude-sonnet-4-6'
```

The `github_token` value comes from an earlier custom GitHub App token step with `id: app-token`.